Hannah is reviewing a colleague's design for an MCP host that runs long simulations. The colleague assumes that once a request is marked for later pickup, the normal reply never comes, and has deleted the code that handles it.

That assumption does not match SEP-1686 (Tasks), the Model Context Protocol proposal created 2025-10-20. It treats tasks as metadata that augments an existing request, not as a separate execution model that replaces it. The original request/response flow stays intact, and the request still gets a response eventually. What a task adds is a second, polling-based mechanism for retrieving the result. Hannah asks for the response handling to be restored, with polling by task ID as an additional path to the result.

The proposal describes the experimental tasks feature of the `2025-11-25` specification, and changes made after finalization are not reflected in it.